**Beta header: definition, with the advisor tool as an example**

A beta header is a value that a developer includes with a Claude Platform request to access experimental features and new model capabilities before they become part of the standard API. One example is `advisor-tool-2026-03-01`. It is required on the Messages API for the advisor tool, a beta feature that lets a faster executor model receive strategic guidance from a higher-intelligence advisor model partway through generation.